For weeks, a running-coach app built on Claude had a single set of test results, and two kinds of file were enough: `results.jsonl` and the transcripts under `traces/`. The developer now tries a stricter prompt about injury advice, copies the same layout into a new folder, and finds no account of the edit in the report.

The requirements of the claude-api skill's eval report grow once a `v1/` variant sits beside `baseline`, whether the developer adds it by hand or `/claude-api hillclimb` does. A non-baseline variant also needs `change.md` (what changed and why), `change.patch` (a unified diff of the edited harness files), and a before/after snapshot pair per edited file.

Leaving these out produces no error. The report builds normally, and its Harness Changes panel, which explains what each variant altered, is empty. Checking that panel after adding `v1/` reveals the omission.